While editing a colleague's write-up of a reusable skill, a technical writer at Anthropic finds three paragraphs of flourish and a last line offering to keep the skill updated and help anyone who gets stuck. The piece is bound for anthropics/claude-code-playground, and the writer wonders whether that friendly offer belongs.

It does not. The GitHub repository's `CLAUDE.md`, a file of instructions for Claude, says: "Keep prose plain and concise. Entries are shared as-is; do not promise support or maintenance." An entry is one shared setup, skill or demo. The repository's README takes the same position, saying entries come with no support and no guarantee they still work, and that examples may break as Claude Code, the Claude API and the models change. The writer trims the flourish and deletes the promise.